A software administrator at a travel company keeps an inventory of everything that colleagues connect to Claude. When the content team asks to bring in its visibility, citation and AI bot traffic numbers, she needs to fill in one column of her sheet: which tools come with the add-on, and how many there are.

The add-on is the Profound plugin in the Claude marketplace, which gives access to a user's Profound data directly from Claude. Under the heading "Tools," its marketplace page names exactly two:

```
search_docs
execute
```

She records the count as two and copies both identifiers as written, in lowercase, with an underscore in `search_docs`. The page at claude.com/marketplace/plugins/profound shows these names beneath the plugin's description, so she notes that address in the inventory beside `search_docs` and `execute`.